On Monday morning, Priyanka finds a request from her CTO: have Claude check incoming pull requests on the company's main projects by the end of the week. She is the admin for the organization's Claude Enterprise plan, and the code lives on GitHub.

What she needs is Code Review, the Claude Code feature that reviews pull requests, generally available on Team and Enterprise plans since October 15, 2026. Setup is an admin's job and has three steps. First, she enables Code Review in the Claude Code settings. Second, she installs the GitHub App. Third, she selects the repositories that she wants reviews to run on. After that, reviews run automatically on new pull requests, and the developers have nothing to configure.